Coffee roasters log their tasting notes in an app that pulls out ratings for acidity, body and sweetness. Its Python backend types `ratings` as a `dict`, and its TypeScript admin tool types the same field with `z.record()`. Both get empty ratings from `claude-opus-5-6`.

The cause is how these SDKs translate such fields for structured outputs. Neither type lists any keys, so the Python SDK sends the `dict`, and the TypeScript SDK sends the `z.record()`, as an object with empty `properties`. The Claude API accepts that object. Because `additionalProperties` must be `false`, the only thing Claude can put there is `{}`.

Here the three keys are known, so the field should spell them out. In Python, `ratings` becomes a nested Pydantic model with `acidity`, `body` and `sweetness` fields. In TypeScript, it becomes a `z.object()` with those same three keys.